"Communicating clearly" is a system prompt block that Anthropic suggests when Claude Fable 5.2 writes final reports or handoffs, whose readers usually have not seen the tool calls or files. It asks for self-contained messages aimed at an intelligent but low-context reader, key points first, and plain words without invented terms or abbreviations. It requests mostly ASD-STE100 Simplified Technical English style: short sentences, one idea each, active voice, consistent terms. Prose carries connected ideas, and bullets hold separate items. The block opens:

```text
# Communicating clearly
Write for an intelligent but low-context reader.
```